# Worked example: a stalled Kubernetes upgrade of self-hosted Claude Managed Agents

An operator starts an upgrade of self-hosted Claude Managed Agents with `helm upgrade`, and Helm reports a conflict on `.spec.replicas`. That conflict means that the replica count was last changed by something other than Helm. No other field is listed, so she runs the identical command with `--force-conflicts`.

This time the command hangs. She opens another terminal and stores the server's Deployment name:

```bash
server=$(kubectl -n cma-server get deployment -l anthropic.com/role=server -o jsonpath='{.items[*].metadata.name}')
echo "$server"
```

Nothing prints, so she checks which cluster `kubectl` points to, corrects it, and gets a name on the next try. She then reads the log of the migration (the schema change that precedes server startup), the end of each server's log, and the Job's status:

```bash
kubectl -n cma-server logs job/$server-migrate
kubectl -n cma-server logs -l anthropic.com/role=server --prefix --tail=20
kubectl -n cma-server get job $server-migrate
```

Had she needed the complete server log, `--tail=-1` would have provided it.

Helm times out, but she doesn't retry yet. The migration Job continues after the timeout, and a new attempt would restart any unfinished index build. With a clean log, she would wait for the Job, since a large database might only need more time.

Her log instead repeats `a migration still waits for {lock}`, with no `pid` on the line. She finds the waiting migration's row in `pg_stat_activity` and gets the blocker from `pg_blocking_pids(pid)`. After deciding that she can't let the transaction finish and can accept losing its uncommitted work, she ends it:

```sql
SELECT pg_terminate_backend(<pid>);
```

She waits for the Job to finish or fail, and then runs `helm upgrade` again.